**A prompt rewrite that the eval never noticed**

Picture a team that rewrites the prompt in its Claude application, reruns the eval, and gets results that ignore the change. The eval script had built its own Claude request from scratch, so it kept testing the old version without raising any warning. Had the script invoked the code that production uses, the rewrite would have been under test. The mistake is called "reimplementing the app," and the remedy is a runner that calls the application's actual entry point.